Two parts of a contract-drafting product need text to appear sooner: a web editor that calls the Messages API, and a background agent built on Managed Agents. The lead developer hopes one setting covers both.

Fast mode fits both parts, with up to 2.5x higher output tokens per second at premium pricing. The value is the same, but its location differs. A Messages API call carries `speed: "fast"` on the request. For Managed Agents, `speed: "fast"` belongs on the agent's model object. On the Claude API, Claude Opus 5.5 supports both.

The editor's call in the Python SDK:

```python
client = anthropic.Anthropic()

response = client.messages.create(
    model="claude-opus-5-5",
    max_tokens=4096,
    speed="fast",
    messages=[{"role": "user", "content": "Draft a termination clause"}],
)
```

Microsoft Foundry is the exception. There, `speed` is left out, and the request goes to a deployment of the fast mode model.